Arrangements with Anthropic, for example organization-wide zero data retention or the HIPAA configuration, determine whether content redaction applies to an organization, and admins have no direct way to change it. Content redaction here should not be read as Claude stripping sensitive data out of conversations. The Compliance API reports whether it applies through `content_redaction_enabled`, one of the organization's effective settings.